**Network calls for the self-hosted Agent Proxy's Google Cloud identity**

Claude Code's self-hosted Agent Proxy makes these calls when it has a Google Cloud identity:

- **Plain HTTP**: the metadata server.
- **HTTPS**: `secretmanager.googleapis.com`, plus the token hosts that its credential file names, such as `oauth2.googleapis.com`, `sts.googleapis.com`, and `iamcredentials.googleapis.com`.

These calls work through Private Google Access. The token hosts listed are examples, so check which ones your credential file names.